Execution order for parallel tool calls on the Claude API belongs to the developer. When Claude returns several `tool_use` blocks in one turn and the tools have ordering dependencies, running them sequentially and stopping at the first failure is a valid strategy (and mandatory for the computer use and browser use tools). Each skipped call still needs a `tool_result` with `is_error: true`:

```json
{
  "type": "tool_result",
  "tool_use_id": "toolu_02",
  "is_error": true,
  "content": "Not executed: the preceding write_file call failed."
}
```